Every sixty seconds, a small script at a veterinary clinic group asks whether the morning appointment-reminder agent has started yet. It does this all day to catch one event, and it still misses the moment when a colleague puts the job on hold.

Scheduled deployments in Claude Managed Agents (beta, `managed-agents-2026-04-01`) run an agent on a cron schedule and report through webhooks, so the polling script can go. Two event families exist:

- `deployment_run.*` events deliver the outcome of each scheduled run: started, succeeded or failed. The run ID arrives as `data.deployment_run_id`.
- `deployment.*` events deliver lifecycle changes: created, updated, paused, unpaused, archived or deleted.

A handler can fetch the full record with the Python SDK call `client.beta.deployment_runs.retrieve(run_id)`.

There is one exception. Manual runs, which are triggered on demand instead of by the schedule, do not emit `deployment_run.*` webhook events, so triggering one won't exercise the clinic's run handler.